**Writing the brief template for helper agents on the Claude API. Anything to add if I'm using Anthropic's elapsed-time technique?**

Yes, one closing line. The technique, measured on Claude Opus 5.5, pairs an urgency sentence with a clock such as `[elapsed 252s]`. In a team, where a lead agent starts helpers through a tool, each helper's brief ends with the sentence:

```text
Time matters here: do not spend time that can be avoided, and the earlier a correct result is obtained, the better.
```

The identical sentence also closes the task in the agent's first `user` message, separated from the task by a blank line. For the clock, keep a single one for the whole team: the lead and every helper read the same elapsed time.